**Retry and outcome handling in `createMeetingCommand`**

`createMeetingCommand`, from the Zoom plugin's distributed meeting reference in anthropics/knowledge-work-plugins, wraps its Zoom API call (`op`) in a retry limited to statuses 429, 500, 502, 503 and 504. Success is recorded on the circuit breaker, cached for 3600 seconds and announced as `meeting.created`. Failure is recorded on the breaker and the error is rethrown.

```ts
try {
  const created = await retry(
    op,
    { retries: 4, baseMs: 300, maxMs: 5000 },
    (e) => [429, 500, 502, 503, 504].includes((e as any).status),
  );

  deps.breaker.recordSuccess();
  await deps.idempotency.put(input.idempotencyKey, created, 3600);
  await deps.queue.publish('meeting.created', { meetingId: created.id, hostUserId: input.hostUserId });
  return created;
} catch (e) {
  deps.breaker.recordFailure();
  throw e;
}
```